An IT engineer at a textile design company is writing the staff notice for days when the key-hosting system has trouble. The draft says, "Integrations may fail, but you can keep typing or talking to Claude as usual." The company is on Claude Enterprise and has added its own encryption key to the organization.

That sentence needs correcting. With customer-managed encryption keys (CMEK), the key lives in the company's key management service (KMS), and an outage there can stop Anthropic from reaching it. On Claude Enterprise, messages in chat and in voice mode are among the requests that store data under the key. They might still succeed for up to 1 hour, and after that they fail until Anthropic can reach the key again.

The revised notice tells designers that both typed and spoken messages may stop working until the key is reachable.